A pull request at a ferry timetable service proposes sorting the agent's instruction folders by theme, with review guides going under a `tools` parent. The reviewer wonders whether the agent will still find them.

It won't at session start. Claude Managed Agents, a beta feature, discovers skills (directories holding a `SKILL.md` file) in a mounted GitHub repository only one directory level below the root `.claude/skills`. A category folder adds a second level:

```text
.claude/skills/tools/code-review/SKILL.md   not discovered
.claude/skills/code-review/SKILL.md         discovered
```

The required pattern is exactly `.claude/skills/<skill-name>/SKILL.md`, so the reviewer should ask for a flat list of skill directories. The limit applies to where `SKILL.md` sits; a skill's own directory can still hold subfolders such as `scripts/`. If a nested layout has already been merged, flattening it takes effect in the next new session.